# A pairing conversation: a first Claude Managed Agents integration in PHP

Priya had the PHP SDK installed and asked Tom where the model name went in the session call.

"It goes on the agent," Tom said. "Managed Agents starts with an agent, the object that carries the model, the system prompt and the tools. You create it with `$client->beta->agents->create`, and only then do you call `$client->beta->sessions->create` to start a session that references it. The agent is reusable and versioned." He added that a session can override those settings for itself alone through the `agent_with_overrides` form of `agent`, but it still needs an existing agent.

She typed the first step, leaving the toolset in a variable for later:

```php
$agent = $client->beta->agents->create(
    name: 'Coding Assistant',
    model: 'claude-opus-5-6',
    system: 'You are a helpful coding assistant.',
    tools: [$toolset], // built with BetaManagedAgentsAgentToolset20260401Params::with(...)
);
```

"What do I keep from the result?"

"`$agent->id` and `$agent->version`. Store the ID and pass it to later sessions. That create call lives in setup, outside the request path."

Priya then proposed enabling `web_search` and `web_fetch`, in case the assistant ever wanted to look something up. Tom asked what the job description said. It said only that the agent helps with coding.

"Then they stay off," he said. "You set `enabled` to true on those two when the job as described needs the web. A general-purpose or open-ended job doesn't qualify. Leave them disabled and tell the user how to switch them on."

"And if the task were to summarize specific public web pages?"

"That job plainly needs the web, so enabling `web_fetch` would fit."